**I've wired up plenty of scanners before. My understanding is that the Semgrep plugin for Claude Code fires from a hook after each file change, with no manual trigger. Correct?**

Correct. The plugin uses a post-tool hook, a step that runs automatically after every file write or edit. That hook runs a Semgrep scan on the changed code, with the goal of catching vulnerabilities before they make it into your codebase. The plugin's listing in the claude.com marketplace describes the result as "a continuous security feedback loop without any manual intervention." Note the scope: the trigger is a write or an edit, and the target of the scan is the code that changed.